**If history has to be append-only on Claude Fable 5.2, how do long sessions ever change instructions or get shorter?**

There are routes for both that don't trip the prefix check, the test that returns a 400 error when thinking blocks are sent back after `system`, `tools`, or earlier messages changed.

For new instructions or a different tool set, send mid-conversation system messages, provided your platform supports them. For a context that has grown too large, use server-side compaction or context editing and stop rewriting old turns yourself.

This advice is for code that builds its own `messages` array. When Claude Code, claude.ai, Claude Managed Agents, or the Claude Agent SDK manages the conversation history, you have nothing to change for Claude Fable 5.2.